A fitness-coaching app's latest prompt tweak appeared to lift its workout-plan score, and the team nearly shipped it. Then someone lined up the repeated runs of the original Claude prompt and found them scattered high and low, with the "improved" result sitting inside that scatter.

The `/claude-api hillclimb` workflow, a loop of changing a Claude app and rerunning a fixed eval, wants low run-to-run variance at small rep counts before climbing starts. A rep is one repeat of the eval on the same variant. When the baseline's per-rep scores swing widely, a win can't be distinguished from variance.

There are two fixes: raise the number of reps, or pick a calmer slice of the eval, meaning a subset of cases whose scores hold steadier between runs. Either beats chasing noise with further prompt edits.